The servers are stopped, yet PostgreSQL refuses to rename a database because it's in use. In a self-hosted Claude Managed Agents restore on Kubernetes, this means that something still holds a connection, and a connection pooler is one example. The fix has two parts: end the remaining connections, then run every failed `ALTER DATABASE ... RENAME` statement once more. To see which connections are open, look at `pg_stat_activity`.